The Claude Tag API, in beta for Claude Enterprise, has three uses that Anthropic named in its October 23, 2026 announcement. An organization can turn Claude on channel by channel from an approval workflow. It can keep its Claude Tag configuration in version control. It can also audit what applies in every Slack channel, including where each setting comes from.